Fetching call material relies on `get_recording`, `get_recordings`, `get_recording_transcript` and `get_recording_view`. For the pipeline, Claude has `get_deal`, `get_deal_view`, `get_company`, `get_company_view`, `get_contact` and `get_contact_view`, while `get_email` and `get_user` cover email and users. Lists come from tools such as `list_companies`, `list_company_fields` and `list_admin_automations`. This set of read tools belongs to the Claap plugin in the Claude marketplace, which brings sales context into Claude.